**Briefing: the ten feature clients of the Zoom Video SDK for Web**

A feature client is an object that the SDK's `VideoClient` (written `client` here) returns for one specific feature. The navigation guide in the Zoom plugin for Claude lists ten of them, each with its own getter.

*Messaging.* `client.getChatClient()` returns a `ChatClient` with `send(message)`, `sendToUser(userId, message)`, `sendFile(file, receiverId)` and `downloadFile(fileUrl, ...)`. The type behind `client.getCommandClient()` is named `CommandChannel`, and it has two methods, `send(text)` and `sendToUser(userId, text)`.

*Recording and transcription.* The `RecordingClient` from `client.getRecordingClient()` offers `startCloudRecording()`, `stopCloudRecording()`, `pauseCloudRecording()` and `resumeCloudRecording()`. Through `client.getLiveTranscriptionClient()`, an app reaches `startLiveTranscription()`, `stopLiveTranscription()`, `enableReceivingCaption(enable)` and `setSpokenLanguage(language)`.

*Streaming.* Three separate clients have streaming in their names. `client.getLiveStreamClient()` has `startLiveStream(url, key)` and `stopLiveStream()`. `client.getBroadcastStreamingClient()` has `startBroadcast()` and `stopBroadcast()`. `client.getRealTimeMediaStreamsClient()` has `startRealTimeMediaStream()` and `stopRealTimeMediaStream()`. Of the three start methods, only `startLiveStream` is listed with arguments.

*Subsessions.* The client from `client.getSubsessionClient()` provides `createSubsessions(names)`, `openSubsessions(rooms)`, `closeAllSubsessions()`, `broadcast(message)` and `getSubsessionList()`, which returns `Subsession[]`.

*Whiteboard and logging.* `client.getWhiteboardClient()` leads to `startWhiteboard(options?)` and `stopWhiteboard()`. The logger's getter is the only one of the ten that accepts an argument: `client.getLoggerClient(options?)` returns a `LoggerClient` with `log(...)` and `setLogLevel(level)`, both of which return `void`.